A draft generated for a law firm has to read as though the firm itself wrote it, which is why firms hand their document templates to the platform that does the drafting. In Anthropic's case study, Chief Product Officer Matt Noe credited Claude models, and Opus in particular, with matching a firm's style in a way personalized to how the lawyer writes. His company, then running Claude Opus 4.8 as the default for its most complex work, is Eve Legal, an AI-native platform for plaintiff-side firms.